The `audience` matcher tests the `aud` claim of an incoming JWT in Claude Platform's Workload Identity Federation. It belongs to a federation rule's `match` block and holds one string, which `aud` must contain exactly. For an array-valued `aud`, a single exactly matching element is sufficient. With the setting below, both `"aud": "claude-jobs"` and `"aud": ["metrics", "claude-jobs"]` pass this matcher. It cannot be the block's only matcher.

```json
"match": { "audience": "claude-jobs", "subject_prefix": "batch-runner" }
```